A technical writer who works in VS Code finds the suggested prompts from Claude Code distracting and wants them gone. A new colleague beside her, installing Claude Code for the first time, notices that setup no longer starts on a dark theme.

Claude Code 2.1.326 accounts for both. The VS Code extension gained a setting named `claudeCode.promptSuggestions`, and it turns prompt suggestions off. That is the setting she needs to change.

Her colleague is seeing a change to first-run setup. In 2.1.326 the preselected theme is "Auto (match terminal)" in place of Dark mode. It is only the preselection that changed, and it affects the setup shown the first time Claude Code runs.